**The `prepaid_` activity types**

`prepaid_auto_recharge_updated` and `prepaid_auto_recharge_disabled` are Claude Compliance API activity types that apply to an API prepaid organization: the first means that auto-recharge settings were updated, the second that auto-recharge was disabled. A separate group concerns prepaid usage credit auto-reload. `prepaid_extra_usage_auto_reload_enabled` marks it being enabled, `prepaid_extra_usage_auto_reload_disabled` marks it being disabled, and `prepaid_extra_usage_auto_reload_settings_updated` marks a settings update. All five are accepted by `activity_types[]` on `GET /v1/compliance/activities`.

```
GET /v1/compliance/activities?activity_types[]=prepaid_auto_recharge_disabled
```